**`tool_name` in `mcp_tool_policy_updated`**

`tool_name` is a string field on the `mcp_tool_policy_updated` activity, which the Claude API's Compliance endpoint `GET /v1/compliance/activities` returns when an MCP tool's permission restriction was set or cleared. Normally it holds the name of the tool whose restriction changed. The special value `*` means that the change applied to the MCP-server-wide default instead of a single tool, as in this excerpt of a record:

```json
{
  "type": "mcp_tool_policy_updated",
  "tool_name": "*"
}
```